A writers' workshop site uses `claude-fable-5-1` in its backend and now wants reader reactions to each story sorted into data that its code can count. The developer checks whether that model can be made to answer in a fixed JSON shape, and whether the Mythos models can too.

The feature is structured outputs on Claude Platform, which make Claude's response follow a JSON schema sent with the request. Support in these two families is as follows.

| Family | Supported model IDs |
|---|---|
| Claude Fable | `claude-fable-5-2`, `claude-fable-5-1`, `claude-fable-5` |
| Claude Mythos | `claude-mythos-5-2`, `claude-mythos-5-1`, `claude-mythos-5`, `claude-mythos-preview` |

Since `claude-fable-5-1` is among them, the site can stay on it. In the Python SDK, the developer sets that ID as `model` in `client.messages.parse()` and passes a Pydantic model describing the reaction fields as `output_format`.